**Scheduled tasks setting and permission in Claude Enterprise**

The **Scheduled tasks** toggle for a Claude Enterprise organization sits in claude.ai under **Organization settings**, on the Capabilities settings page, in the **Remote sessions** section. An owner who turns it off stops new cloud scheduled task runs for every member, although scheduled tasks belonging to Claude in Slack can keep running. For a single user, remove them from the organization or take away any custom roles that give them the scheduled tasks permission. These steps matter because the beta IP allowlist doesn't stop a blocked user's runs.